Left at its default, a dynamic workflow run in Claude Managed Agents (beta) may live for a full 24 hours. A nightly check of sources that normally wraps up in about fifteen minutes can be given a much shorter window. Since the agent is able to set a shorter lifetime, the developer requests one in the agent's `system` prompt, leaving headroom of a few times the expected duration and keeping the figure below 24 hours. For this job, the sentence "Give the run a one-hour time limit." does it.